"How long should my script pause when it is nearly out of Zoom requests?" asks a university IT technician who pulls meeting details for lecture scheduling.

The proactive throttling example `throttledRequest`, in the rate-limiting guide of the partner-built Zoom plugin for Claude, answers this once remaining quota drops under 10%. It uses `X-RateLimit-Reset`, the Unix timestamp at which the per-second limit resets, multiplies it by 1000 and subtracts the current time:

```javascript
if (remaining < limit * 0.1) {
  const resetTs = response.headers.get('X-RateLimit-Reset');
  if (resetTs) {
    const waitMs = (parseInt(resetTs) * 1000) - Date.now();
    if (waitMs > 0 && waitMs < 10000) {
      await sleep(waitMs);
    }
  } else {
    await sleep(1000);
  }
}
```

The code sleeps only if the wait is positive and under 10,000 ms. Without the reset header it sleeps 1,000 ms. The values `remaining` and `limit` come from `X-RateLimit-Remaining` and `X-RateLimit-Limit`, and each defaults to 999 when its header is missing.